Putting an existing Claude Managed Agents agent to work from Ruby means opening a session that points at it. The order is fixed: the agent comes first, the session second. Below, `agent` is the result of `client.beta.agents.create` and `environment` the result of `client.beta.environments.create`. Later calls, such as sending a message, refer to the session by `session.id`, which comes from the beta method `client.beta.sessions.create`.

```ruby
session = client.beta.sessions.create(
  agent: {type: "agent", id: agent.id, version: agent.version},
  environment_id: environment.id,
  async_tools: {type: "enabled"},
  title: "Quickstart session"
)
```